**SSH'd into a dev box with no GUI. `ant auth login` wants a browser. Options?**

Add `--no-browser`:

```sh
ant auth login --no-browser
```

By default, the login command of Anthropic's `ant` CLI opens a browser to get a short-lived token for the Claude API and saves it in a profile. On a remote host without a browser, this flag makes it print the authorize URL and accept the code back in the terminal. Open the URL on a machine that has a browser, then paste the code into your SSH session. This is still an interactive login, intended for development. If the host runs unattended work, as a CI runner, server or container does, use Workload Identity Federation instead.